**The planning text in the synthetic test data notebook**

The planning text is the block inside `<planning>` tags that Claude writes when generating a test case in the Claude Cookbook notebook "Generate synthetic test data for your prompt template", a Python notebook whose `MODEL_NAME` is `claude-sonnet-5-5`. In the customer support example it has two parts. The first summarizes what the prompt template is for. The second goes through each variable, `DOCUMENTS` and `QUESTION`, saying who would supply it in production and what length, format and tone a realistic value would have.